A Ruby developer maintains a shop tool that asks Claude for product descriptions. Every failure lands in one generic rescue block, so a wrong API key and a dropped connection produce the same alert.

The Claude API Ruby SDK separates these cases with typed exception classes under `Anthropic::Errors`:

| Failure | Class |
|---|---|
| 400 | `BadRequestError` |
| 401 | `AuthenticationError` |
| 403 | `PermissionDeniedError` |
| 404 | `NotFoundError` |
| 422 | `UnprocessableEntityError` |
| 429 | `RateLimitError` |
| >=500 | `InternalServerError` |
| network | `APIConnectionError` |

The base classes are `APIStatusError` and `APIError`. For the shop tool, `rescue Anthropic::Errors::AuthenticationError` handles the bad key, which is not retryable, and `rescue Anthropic::Errors::APIConnectionError` handles the dropped connection, which is. Specific clauses like these go ahead of any clause for a base class.